`/big-bets` is a Claude Code command that has Claude find and rank high-value jobs, meaning large pieces of work such as a new feature or a cost fix. Enter it at the Claude Code prompt or in a new cloud session. It requires access to auto mode. Text added after the command narrows the search to a goal or an idea:

```text
/big-bets cut our cloud bill
```

The command is in public beta on some plans and is unavailable in organizations with the HIPAA configuration.